**Prompt caching keeps its usual rules inside a thread**

Prompt caching on a message thread operates the same way as on a request without `thread`. Message threads, in beta on the Claude API, store the conversation so that later turns send new messages alone, yet the thread caches nothing on your behalf. Choosing where `cache_control` breakpoints go remains your job. Each request of the thread needs a breakpoint if each new turn is to be cached. A request that has none might still read part of the conversation from the cache.